**`GET /v1/messages/batches/{message_batch_id}`**

`GET /v1/messages/batches/{message_batch_id}` retrieves a Message Batch in the Claude Message Batches API. The endpoint is idempotent and can be used to poll for the batch's completion. Its response contains a `results_url` field, and a request to that URL gives access to the results. The results endpoint, shown second below, streams a batch's results as a `.jsonl` file.

```
GET /v1/messages/batches/{message_batch_id}
GET /v1/messages/batches/{message_batch_id}/results
```